**`id`, `name` and `archived_at` on listed memory stores**

`id`, `name` and `archived_at` are fields exposed on each store that `client.beta.memory_stores.list()` returns in Python. The method covers the Claude Managed Agents memory stores (beta) in the workspace and skips archived ones by default. Setting `include_archived` to `true` brings them in. Java and PHP call the option `includeArchived`, while C# and Go use `IncludeArchived`.

```python
for memory_store in client.beta.memory_stores.list(include_archived=True):
    print(memory_store.id, memory_store.name, memory_store.archived_at)
```